**Someone in code review told me to "ground it in quotes" for my long-transcript prompt. What does that mean in practice with Claude?**

They mean a two-step prompt for long document tasks. First, Claude quotes the parts of the document that are relevant. Second, it carries out the task based on those quotes. Giving each step its own tag keeps the two apart:

```text
Find quotes from the transcript that are relevant to the launch schedule. Place these in <quotes> tags. Then, based on these quotes, list every agreed date. Place that list in <info> tags.
```

Quoting first helps Claude concentrate on the relevant content and ignore the rest of the document. The technique applies to current models, among them Claude 4.6 and later and Claude Haiku 4.5. Put this instruction below the transcript.